# Choosing a Zoom Mail Integration Path: A Decision Guide

Developers who go looking for a "ZMail JS SDK" will not find one. The Zoom Mail Integration reference (`zmail-sdk.md`), part of the zoom-apps-sdk skill in the partner-built Zoom plugin for Claude in Anthropic's knowledge-work-plugins GitHub repository, stresses that no standalone SDK of that name exists. It offers two routes instead.

**First, check eligibility.** The reference lists three prerequisites: a Zoom Workplace Pro, Standard Pro, Business or Enterprise account, Zoom Mail turned on, and an OAuth app with mail scopes. Pro accounts have Zoom Mail by default, whereas Business and Enterprise accounts must enable it.

**Does the work happen on a server?** Choose the Zoom Mail REST API, which handles server-side email operations. Its base URL is `https://api.zoom.us/v2/emails`, and sending a message is a POST to `/emails/mailboxes/{email}/messages/send`.

**Should the app run inside the Zoom client?** Choose the Zoom Apps SDK and build a mail plugin, which is an app that runs inside the Zoom Mail tab. The SDK comes from npm:

```bash
npm install @zoom/appssdk
```

It can also be loaded from the CDN:

```html
<script src="https://appssdk.zoom.us/sdk.js"></script>
```

**Does the idea match a known plugin use case?** The reference names five: email templates, which insert pre-built templates; a signature manager for dynamic email signatures; meeting links, which auto-insert Zoom meeting links; CRM integration, which pulls contact info into emails; and translation of email content. An idea on this list points to the Zoom Apps SDK route.